An organization for customer use that the Verification Portal creates or links becomes the place for all remaining setup steps. This can happen while a company prepares to offer Enterprise Frontier Safeguards (EFS) to customers on Claude Platform. An organization that processes protected health information (PHI) doesn't get EFS, so a company whose organization processes PHI, and which is offered no other organization by the portal, should stop and ask its Anthropic account team.